# Ticket walkthrough: "We have credit, so why did it fail?"

**The ticket.** A startup uses a slide-generation product and has linked its Claude organization through Linked billing, the beta Claude Platform OAuth feature that charges a customer for the Claude API usage it causes in a product. It writes: "Generation stopped working, but our account shows a balance."

**Why the product's team owns it.** Anthropic provides linked customers with just an approval page and a Linked platforms page in their Claude Console. Everything else about the app, billed Claude usage included, is supported by the app's operator, which is why operators should publish a contact route.

**What the logs show.** The Claude API answered with a 402, `linked_organization_spend_limit_reached`. The name suggests a limit, but the response doesn't distinguish a spend limit from missing credit. It can also appear when nothing on the billed account is able to pay.

**What the agent asks.**

1. *Where did the balance come from?* Credits from Anthropic's startup, VC, and partner programs can't fund these requests. The monthly API credits bundled with Claude Max, Ultra, and Team plans can't either.
2. *Has credit been bought in the Claude Console for this organization, or is it on invoiced billing?* Purchased credit can pay, and an invoiced organization is invoiced. The account that matters is the billed one, here the startup's.
3. *Has a limit been reached?* The startup should check its spend cap for the app and its monthly spend limit.

**Outcome.** The whole balance came from a startup program. The agent advised buying credit in the Claude Console.